Code that executes a single shell command and then exits can leave a task half done, since Claude may follow a result with another request in the same session before finishing its answer. An application using the bash tool on the Claude API therefore loops: it runs what was asked, returns the output in a `tool_result` block, and reads the new response. The condition for going around again is one field value, `stop_reason` equal to `tool_use`.